Are the answers correct? Are they of good quality? What happens with unusual inputs? A developer who has run an application's own prompts and data through two Claude models, such as Claude Haiku 5.5 and Claude Sonnet 5.6, asks these questions of each model's results. They correspond to the three things to compare across Claude models: response accuracy, response quality, and edge-case handling.